**How do I keep a provider update from surprising my Claude infrastructure?**

*We got burned once by a different provider renaming an argument. I'm about to add `anthropics/anthropic` and want to avoid a repeat.*

Commit your Terraform lock file alongside the configuration. The concern is real for this provider: the Anthropic Terraform provider, which manages Claude Platform resources as code, is in beta, and during the beta both its resource types and the arguments that they accept can change.

With the lock file in version control, the timing is yours. You choose when to adopt those changes, so the move can be scheduled and reviewed like any other edit to your infrastructure. The lock file doesn't stop the provider's schema from evolving during the beta. What it gives you is the choice of the moment at which your configuration takes the changes on.